Opening a Claude Code background session moments after you dispatch it, before its process has finished starting, makes Claude Code wait for that process. This waiting behavior applies from v2.1.246. On earlier versions the same quick open could halt the new session, and the user then saw this notice:

```text
Session <id> was stopped while the respawn was in flight
```

A session left stopped that way can be restarted with `claude respawn <id>` or by opening its row again in agent view.